A live chat moderator's assistant for a gaming community is moving to Claude Haiku 5.5. The developer assumes that whenever a safety classifier halts a streamed reply, another model will pick it up automatically. That assumption doesn't hold for this model.

Fallback on Claude Platform means continuing a refused request on a second model, either inside the API (server-side) or in the SDK (client-side). On Claude Haiku 5.5, server-side fallback isn't available. Client-side fallback exists, but it retries only some refusals in a stream. The assistant therefore still needs its own handling for the ones that aren't retried: check for `stop_reason` `"refusal"` when the Messages API stream ends, swap the partial text for a message, and remove the declined turn from the conversation history.